A clause stating that a breach of confidentiality may cause irreparable harm, and that equitable (injunctive) relief may be appropriate, raises no concern in a quick NDA screen. A clause fixing damages ahead of time does, because liquidated damages are to be avoided in non-disclosure agreements. So does a mutual NDA whose remedies favor one side, as they ought to bind both parties equally. Claude is given these three tests by the "Remedies" criterion of triage-nda, a skill that Anthropic publishes in the legal plugin of its knowledge-work-plugins repository.